**I'm new to these templates and want to see sample steering events for Model Builder. Is `steering-examples.json` the right place to look?**

Yes. The Model Builder managed-agent template in Anthropic's anthropics/financial-services repository provides its example steering events in the file `steering-examples.json`, and the template's README simply points readers to that file. The arrangement is common to the repository: each managed-agent template ships with a `steering-examples.json`. A steering event is a short text instruction for an agent. As an illustration from a sibling template, the `earnings-reviewer` agent's steering event has the form `Process earnings: <ticker> <period>`.